A freelance illustrator named Tomasz uses Claude on the Pro plan. He keeps client mail in a personal Microsoft account, and the art college where he teaches part time gave him a second Microsoft account. He would like Claude to see both mailboxes at once.

Claude's Microsoft 365 connector is open to him, since it is available on all Claude plans: Free, Pro, Max, Ultra, Team and Enterprise. A personal Microsoft account can be connected on Free, Pro, Max and Ultra, so his Pro plan qualifies. The obstacle is that a user can connect only one Microsoft account at a time. Tomasz has to pick either the personal account or the college's work or school account, according to which mail and files he wants Claude to work with.